**Which network hops belong on the trusted list**

Anil's Claude apps gateway sits behind two pieces of network equipment. One writes the address of whoever connected into the forwarding header; the other passes traffic through and adds nothing. He is tempted to mark both as trusted.

The setting is `listen.trusted_proxies`, and the gateway's log hints give the test for it. Claude Code 2.1.318 (November 4, 2026) improved those hints to say that only a proxy that adds the connecting address to `X-Forwarded-For` itself should be listed.

Anil applies the test to each device. The first one adds the connecting address to `X-Forwarded-For`, so it can go in `listen.trusted_proxies`. The second does not add the address itself, so it stays off the list even though it sits in front of the gateway. What the release reported changing was the wording of the log hints.